Anthropic's Customer Support plugin, from the knowledge-work-plugins GitHub repository, draws different information from a support platform and from a CRM. The support platform, meaning the team's ticketing system, supplies ticket history and customer context once it is added. The CRM supplies account details and contact information. Both are additional data sources that users connect through their Claude settings, and the plugin's README recommends them for the richest experience.